A red "answer lost" badge appears in the admin panel of a board-game rules helper. The developer wrote the badge logic himself: any finished investigation request from Anthropic whose reason field is empty gets flagged, and a teammate is told to resend the findings.

That logic draws too strong a conclusion. The request is a Safety Case in Enterprise Frontier Safeguards (beta), and its file in the Case bucket looks like this in part:

```json
{
  "status": { "type": "closed", "reason": null }
}
```

`status.reason` can be `null` while Anthropic does hold the team's response file, so the value is no evidence of a loss. Resending doesn't help either, since a response file written after the close is ignored. The badge should read "unknown", and on Claude Platform the panel can settle the question by reading the case through the Safety Cases API, which always gives a reason.